**New hires arrive on the seat that includes Claude Code**

Priya administers Claude for a logistics firm. Three new account managers were added through the company's automated user provisioning, and each one showed up with Claude Code access that nobody had requested.

Her firm is on a legacy Claude Enterprise plan with two seat types. Chat covers Claude on web, desktop, and mobile apps, and Chat + Claude Code adds Claude Code. On these plans, a user provisioned via JIT or SCIM is automatically given the highest-available seat type when added, which means Chat + Claude Code whenever one is available.

The assignment can be changed afterward by Admins and above. Priya opens Organization settings > Members, finds each account manager, clicks the dropdown under Tier, and selects "Chat." Those members lose Claude Code access with the move.